**Q: We piloted Claude for M365 with a sideloaded manifest and now want the pilot group on the store version. Does their data come along? And what if we later go back?**

It comes along in both directions. Moving Claude for M365 from a sideloaded manifest to a store listing keeps the stored data intact, and so does moving from a store listing to a sideloaded manifest. Both installs load from `https://pivot.claude.ai`, and browser storage on the device is keyed to that address.

One related switch behaves differently. If the move also swaps the standard manifest for the custom third-party manifest, or the reverse, storage stays intact but the history list changes, since the connection mode change counts as an identity change.